Halfway through a family-history session, a genealogy app's requests begin failing with a 400 error. The developer rebuilds the `tools` array on every request and lists only what the current screen needs, so `search_parish_records` disappeared when the user moved on to drawing the tree.

That search had been handled with async tools on the Claude Messages API: the app answered the call at once with a `tool_result` block whose `status` was `"running"` and sent the records later in a second block. A tool answered this way has to stay defined in every later request of the conversation. The rule holds while the call is running, and it still holds after the final result has ended the call. The fix is to remember which tools were answered asynchronously in each conversation and always include their definitions in `tools`, whichever screen is open.